Priyanka, a technical writer, saved a Claude Code slash command for her documentation project and wants to rule out the basic mistakes before she thinks about whether the prompt inside it is any good.

Her starting point is Level 1, syntax and structure validation, in `testing-strategies.md`. That guide belongs to the command-development skill of the plugin-dev plugin in Anthropic's claude-plugins-official repository. Level 1 looks at three things: the syntax of the YAML frontmatter (the optional settings block fenced by `---` lines at the top), the Markdown format, and the file's location and naming.

In the guide's examples, a correctly placed command is a `.md` file in `.claude/commands/`. These checks happen in an ordinary shell, without invoking the command:

```bash
# Validate YAML frontmatter
head -n 20 .claude/commands/my-command.md | grep -A 10 "^---"

# Verify file has .md extension
ls .claude/commands/*.md
```